# Subagent messages in the Claude Code event stream

When Claude Code runs non-interactively with `claude -p` and `--output-format stream-json`, the stream contains more than the main conversation. Claude can hand work to a subagent through the Agent tool, and some skills run in a subagent of their own; these are called forked skills. Their activity shows up as ordinary `assistant` and `user` messages mixed in with the rest.

The field that separates these messages is `parent_tool_use_id`. In the main conversation it is `null`. In a subagent or forked-skill message it identifies the run that produced the message. If Claude calls the Agent tool from the main conversation, the subagent's messages hold the ID of that Agent `tool_use` block. If Claude calls the Skill tool for a forked skill from the main conversation, the value is the ID of that Skill `tool_use` block. In both cases the messages arrive while the work is still going on.

A run opens in a predictable way. For a forked skill, and for a foreground subagent that is not a fork, the first message is a `user` message containing the subagent's prompt or the skill's content. What follows by default is the run's `tool_use` and `tool_result` blocks, which show the tools it called and what they returned.

Versions matter for forked skills. One that Claude starts with the Skill tool from the main conversation emits its `tool_use` and `tool_result` blocks from Claude Code v2.1.86, while its opening `user` message appears only from v2.1.265.